`fallback-credit-2026-07-01` is an example of a Claude Platform beta header. Headers of this kind open access to an experimental feature or a new model capability ahead of its inclusion in the standard API. This one enables fallback credit on the Messages API, where a refusal returns a token that lowers the cost of a retry on another model. It is sent on the first request and on the retry.